**Recovering biological signal lost during batch integration**

If an scvi-tools integration has stripped out real biology along with batch differences, the model has removed too much variation. One remedy brings in cell type labels through scANVI, created with `scvi.model.SCANVI.from_scvi_model(scvi_model, labels_key="cell_type")`. Another lowers the model's capacity with `n_latent=10`. A third describes batches as categorical covariates in place of `batch_key`. In the troubleshooting guide of the scvi-tools skill, shipped in Anthropic's Bio-Research plugin in anthropics/knowledge-work-plugins, this problem is called over-correction.